During a large parallel run, Ingrid notices errors from several agents. The messages name different files, and she cannot tell whether she has many small problems or one shared one.

The fleet view of the code-modernization plugin's live pane for Claude Code (early access, enabled with `CLAUDE_CODE_ENABLE_FUNCTION_HOOKS=1`) groups such failures. It folds out paths, numbers and quoted values, and folds together one cause that words itself differently per command. When agents fail the same way, the pane lists the failure with an example of what the failing calls were aimed at. A bare exit code or a malformed call is not counted as a cause.

The transcript reports the failure once it is a pattern for a fleet that size (three agents, or one in twenty), and once more if it spreads fivefold. The plugin's reasoning is that one cause across agents belongs in the playbook, not in each agent.